A museum's archive tool packs a huge amount of scanned material into one call to Claude, and the call comes back with HTTP status 413. The developer had assumed there was a single ceiling, but another of her calls with a bigger payload went through.

The first-party Claude API sets the maximum request size per endpoint, and going over it returns a 413 `request_too_large` error:

| Endpoint | Maximum request size |
| --- | --- |
| Messages, Token Counting | 128 MB |
| Message Batches API | 256 MB |
| Files API | 500 MB |
| Sessions, Agents, Environments (beta) | 32 MB |

Her failing call was a `POST /v1/messages` request above 128 MB, while the larger one that succeeded was an upload to `POST /v1/files`. She should check each payload against the limit of the endpoint it targets and keep the Messages request within 128 MB.